**If I get the flagged-message token inside our staging workspace, it stays confined to staging, yes?** I'd like to hand out the narrowest access possible.

It doesn't stay confined. On Claude Platform, the access token that reads a Safety Case's flagged messages covers every workspace in its organization, no matter which workspace you got it for. Treat a token from staging as able to read flagged messages from your other workspaces too.

What narrows it is the scope and the role. The token needs the `flagged_messages:read` scope, and getting it requires the admin role in your Claude Console organization. It can also read a message only when one of your Safety Cases lists that message. The Safety Cases API is in beta and belongs to the Compliance API.